"DIS Standard" is short for Digital Industry Standard when the term appears in connection with Anthropic's compliance in Australia. The abbreviation is used in the title of the Claude Help Center article "Report a Concern: Australian DIS Standard compliance", which links to the place where Australian users report concerns about Anthropic's compliance with that standard.